Did the overall figure shift, or only the split by project? That question helps sort out a rerun of an old month's project report in the beta Usage and Cost Analytics API on Claude Platform. A different organization total points to usage and cost that changed later under the data freshness rules. The other cause to start with never alters that total: usage moving between projects, which can happen to some usage dated before December 15, 2026 (UTC).